**A coworker's pull request calls `AnthropicGoogleCloud()` with empty parentheses. Did they forget the arguments? Our old Python client needed a project and a region.**

The empty call is correct. When Python code moves from Claude Models on Google Cloud (Google managed) to Claude Models on Google Cloud (Anthropic managed), `AnthropicGoogleCloud` takes the place of `AnthropicVertex`, and you create it without arguments:

```python
from anthropic import AnthropicGoogleCloud

client = AnthropicGoogleCloud()
```

This client picks up two values, your project and your workspace ID, from environment variables. Those variables have to be set before the code runs, so during review, confirm that the environment where the app is deployed defines both. The pull request should also change the import line, so that it names `AnthropicGoogleCloud` and no longer `AnthropicVertex`.